**Worked example: fetching every file on one chat message (Compliance API, Python)**

Suppose a chat message read through Claude Platform's Compliance API lists three file IDs. Its `files` array has one. Its `generated_files` array has two, one in the form `claude_file_...` and one in the form `claude_gen_file_...`. The task is to get content or metadata for all three.

Two endpoint families exist, and the simplest routing goes by the array that supplied the ID:

```python
def endpoint_family(array_name: str) -> str:
    if array_name == "generated_files":
        return "/v1/compliance/apps/chats/generated-files/"
    return "/v1/compliance/apps/chats/files/"
```

Both generated IDs go to the generated-file endpoints, which accept every ID in that array whatever its prefix. The ID from `files` goes to the file endpoints.

Routing all three to the file endpoints would work only in part. They accept `files` IDs, project file IDs (including `claude_proj_file_...`) and the `claude_file_...` form of generated file, but the remaining ID fails with a 400 `invalid_request_error` such as:

```text
Invalid claude_file_id format: 'claude_gen_file_01TbR8wAcCeFhJkLnPqStUvX'
```

A different slip is to put the chat's own ID in a generated-file path:

```text
Invalid claude_gen_file_id format: 'claude_chat_01H5CWunD7RpVJ5bHa8RCkja'
```

Both errors mean that the ID in the path has a form the endpoint does not accept, and both quote the value sent. If the routing was correct and the error still appears, the ID was truncated or altered, so copy it again from the response that returned it.

The prefix does matter for deletion. The `claude_gen_file_...` file cannot be deleted on its own, whereas the `claude_file_...` file has its own documented steps under "Content that remains after a delete".